# Tag Mode and Agent Mode in Claude Code Action Compared

Claude Code Action, published from `anthropics/claude-code-action`, runs in one of two modes. The function `detectMode()` in `src/modes/detector.ts` chooses between the names "tag" and "agent" automatically.

| | Tag mode | Agent mode |
|---|---|---|
| Purpose | Responding to `@claude` mentions on issues and PRs | Running a task given in the `prompt` input |
| Selected when | A comment or issue event with `@claude` triggers the run | `prompt` is provided |
| Prepare function | `prepareTagMode()` from `src/modes/tag/` | `prepareAgentMode()` from `src/modes/agent/` |
| Prompt | Built from GitHub data | The user's prompt, written directly |

Tag mode does more work before Claude starts. `prepareTagMode()` fetches GitHub data with `src/github/data/fetcher.ts`, turns it into markdown with `src/github/data/formatter.ts`, and saves it to a temp file through `createPrompt()`. The result includes the issue or PR body, comments, the diff and CI status. The repository's CLAUDE.md describes prompt construction as "the most important part of the action," because the prompt is what Claude sees.

Tag and agent are not to be confused with the permission mode, which is handled separately in `src/modes/permission-mode.ts`. The action starts sessions in auto permission mode by default. That default does not apply with `allowed_non_write_users`, `allowed_bots`, a custom `ANTHROPIC_BASE_URL` or `path_to_claude_code_executable`, nor with a `settings` input that sets a base URL, sets another mode or is a file path. The repository's own workflows pass `--permission-mode auto` explicitly anyway, so that its hardening check can see the flag and a changed default can't weaken them.